Grace, a QA lead, runs a labeling command from a Claude Code mod roughly every twenty minutes. The mod marks its long rules for caching, but her calls never seem to benefit, and she searches the `$.model.complete` options for a way to keep the cached rules longer.

The call has no say in this. A prompt cache entry that a mod's `$.model.complete` call creates lasts five minutes after its last use, so it expires between her runs. This lifetime, the TTL, comes from the user's Claude Code settings and not from the call.

To get one hour, Grace sets `subagentPromptCacheTtl` to `1h` in her Claude Code settings. Her twenty-minute gaps then fall within the TTL. Because the value belongs to each user's settings, the mod's author can't choose it through the request.